**Height of a multi-line `Input` in a Claude Code mod**

A multi-line `Input`, meaning a Claude Code mod's text field with `rows` set to 2 or more, takes up the number of rows that `rows` specifies. The height of the pane or band it is drawn in is the upper limit. While the field has focus, longer text scrolls inside it.

```javascript
Input({ key: 'note', label: 'Note', placeholder: 'Write a note', rows: 4, onSubmit: () => {} })
```

This field takes four rows where they fit. Multi-line drawing needs Claude Code v2.1.301 or later and applies to the terminal and the Desktop app, since the VS Code extension holds one line.